`aws bedrock put-account-data-retention` changes an account's data retention mode on Amazon Bedrock's `bedrock-runtime` endpoint. In zero data retention (ZDR) setup for end customers, you pass it the mode `none`:

```bash
aws bedrock put-account-data-retention --mode none --region us-east-1
```

With `none` in place, Amazon Bedrock blocks any model that would store requests or responses. Use it only in accounts that have ZDR, after checking your models. The `bedrock-mantle` endpoint has a separate setting.